**Q: I'm new to this. A teammate told me everyone has to add Anthropic's outbound IP ranges to their firewall before using MCP connectors. Is that a required setup step?**

No, it depends on your network. Anthropic's outbound IP addresses (`160.79.104.0/21` and `153.61.208.0/20`) are the ones it uses to connect to your systems. You need to allow them only when a firewall or an IP allowlist restricts connections from Anthropic services, such as MCP connectors. If nothing filters those connections, you can leave your configuration alone.

Your teammate may be thinking of the opposite direction. Letting your own network reach the Claude API, Claude Console, or claude.ai involves a separate list, Anthropic's inbound IP addresses.